**What does Agemo mean when it calls LLMs "stakeholders" in the CodeWords infrastructure?**

The phrase comes from Agemo co-founder Osman Ramadan, describing how the company designed CodeWords, its Claude-powered workflow automation platform. Large language models (LLMs) were considered from the start as parties the environment had to be built for. He said: "We built the environment for LLMs from the beginning, considering them as stakeholders in our infrastructure." The payoff, according to Ramadan, is in where the team spends its effort: "This enables us to focus on increasing intelligence rather than model-specific plumbing."